Memory stores, whose contents Anthropic stores and copies into the sandbox for a session, put two demands on the host of a Claude Managed Agents self-hosted sandbox. The host has to be POSIX, meaning Linux or macOS, and `/mnt/memory` has to be writable. Windows is not supported for memory stores, because the worker opens memory files with `O_NOFOLLOW`.